**Nobody needs my entity extraction results right away. Is there a discount for waiting?**

Yes. The Message Batches API on Claude Platform gives 50% off for jobs that can wait up to 24 hours. Large-scale knowledge graph extraction with Claude fits it well: production graphs are built from thousands of documents, and the Claude Cookbook pipeline makes one structured-output call per document, so the bulk of that work can go through batches at half price. The condition is the wait. If you need a document's entities and relations immediately, a job that may take up to 24 hours isn't the right fit.